Three rules make a price defensible in the Claude for Manufacturing quoting chain: the hours ladder, the default variance threshold and the outbound check. These are the rules that get lost, the plugin warns, when a chain prices from its memory of the member skills instead of reading them. To prevent that, the `rfq-to-quote` skill instructs Claude to load the SKILL.md of each member skill (`customer-inquiry-intake`, `data-consolidate`, `quote-build`) before running the step that belongs to it.